Two jobs make up most of the traffic a developer deals with after an MCP client has connected to an MCP server: finding out what tools exist, and running one of them. The Model Context Protocol (MCP) specification defines a request and a result message for each. Discovery uses ListToolsRequest and ListToolsResult, while execution uses CallToolRequest and CallToolResult. These are the main message types, though not the only ones in the specification.